After each marathon, a running club's app reads a results page with thousands of finishers to report on a dozen members. The developer maintains a brittle trimming script, because loading the entire page burns tokens.

Dynamic filtering in Claude's web fetch tool can replace it. Full webpages and PDFs consume tokens quickly, so Claude writes and runs code that filters fetched content before it is loaded into context. It is particularly useful for processing structured data from webpages, extracting specific sections from long documents, filtering relevant information from PDFs, and reducing token costs on large documents.

The developer sets the tool's `type` in the Messages API request to `web_fetch_20260209` or later, for example `web_fetch_20260318`. The feature works with Claude 4.6 and later models and Claude Mythos Preview. Microsoft Foundry deployments hosted on Azure do not support it.